**Easiest fix for an analyst who can't open EFS transcripts: `s3:GetObject` on the whole bucket?**

That grant is too wide. The KMS key of an Enterprise Frontier Safeguards (EFS) bucket also encrypts the retained data, so give your users no S3 grant on other folders. In the analyst's own IAM policy, allow:

- `s3:GetObject` under `transcripts/`, `review-cases/`, `review-responses/`, `review-summaries/` and `review-notices/`
- `s3:ListBucket`, limited to those folders by an `s3:prefix` condition
- `kms:Decrypt` on the key

For earlier versions of a file, add `s3:GetObjectVersion` and `s3:ListBucketVersions` with the same limits. Nothing that the Terraform setup file created has to change for this.